Claude for PowerPoint edits at the level of individual objects, such as a slide title. A user who finds the title "Regulatory Landscape" too generic can select it and say, "Make this title more specific to the story we're telling." In one fintech deck, Claude changed it to "Regulation as a Growth Catalyst" and kept the body content the same. Object-level editing avoids regenerating a whole slide to fix one headline or tighten one paragraph.